Knowing that Claude Mythos 5 goes by `anthropic.claude-mythos-5` on Amazon Bedrock, or by `claude-mythos-5` on Claude Models on Google Cloud, tells a developer what to type for that one model. It does not explain how Claude model IDs work, what an alias does, or how a pinned snapshot behaves. Those three questions are answered on one Claude Platform page: "Model IDs and versioning", at https://platform.claude.com/docs/en/about-claude/models/model-ids-and-versions.